**Worked example: a possible data breach and `/brief incident`**

Suppose an in-house lawyer learns that a data breach may have occurred. The lawyer's team uses the legal plugin from Anthropic's knowledge-work-plugins repository, whose `/brief` skill offers a rapid brief on a developing situation. The command has this form, with the incident described in place of the bracket:

```
/brief incident [topic]
```

The facts are still incomplete, and the skill anticipates that. Its instruction to Claude is that speed matters, so the brief should be produced quickly from the information available instead of being held until everything is known.

The report is headed "Incident Brief: [Topic]". A "Prepared" line records the timestamp, and a "Classification" line carries a severity assessment if one is determinable.

Because this incident may involve a data breach, Claude is instructed to flag the notification deadlines that apply. The example that the skill gives is 72 hours for GDPR, the EU data protection regulation. In the template, regulatory notification requirements belong under "Immediate Legal Considerations", together with preservation obligations and privilege concerns. The next heading, "Relevant Agreements", gathers contracts, insurance policies or other agreements that the incident may implicate.

One more instruction depends on how serious the matter is. If it is significant, Claude is to recommend engaging outside counsel. The finished brief is not legal advice, and the skill says that qualified legal professionals should review it before it is relied upon.